Four activities make up the capability list of one AI search platform in the Claude Marketplace. The first is building an AI content program, the second is earning trusted third-party placements, the third is amplifying influential voices and channels, and the fourth is engaging key communities. AirOps names these four as what users can do with the AirOps AI Marketing Platform.